**We already ship an MCP server. Is anyone actually publishing a skill next to theirs, or is that only theory?**

Providers are doing it. Anthropic reported on April 22, 2026 that it was increasingly common for a provider to publish a skill alongside its MCP (Model Context Protocol) server. Canva, Notion and Sentry were among those doing so in Claude at that time, each listing the skill next to its connector in Anthropic's web directory. The reason for pairing them is that the agent gets two things: the raw capabilities from the server, and what Anthropic calls an "opinionated playbook" for using those capabilities well, which the skill provides.